**Reading a `PreToolUse:Bash hook error` line**

A Bash tool call in Claude Code can come back to Claude with an error like this one in place of command output:

```text
PreToolUse:Bash hook error: [${CLAUDE_PROJECT_DIR}/.claude/hooks/no-rm.sh]: Blocked: rm commands are not allowed
```

The closing words, `Blocked: rm commands are not allowed`, are what the script in brackets wrote to stderr. The command itself never ran. This line is the result of a `PreToolUse` hook on Bash exiting with code 2, so the stderr message in such a script is the explanation that Claude gets for the refusal.